Claude Fable 5.2 and Claude Opus 5.6 each have example use cases on Claude Platform. Those for Claude Fable 5.2 are agent sessions that run for hours, multistep deep research, and analysis carried through to a finished document, spreadsheet, or deck. Those for Claude Opus 5.6 are multihour autonomous coding agents, large-scale refactoring, complex systems engineering, vision-heavy workflows, and computer use.